Each time Lucía, a grant writer at a wildlife charity, starts a chat with Claude, she pastes in the funder's guidelines, last year's report and a paragraph about tone. Her chats about the application are scattered among unrelated ones.

Projects in Claude replace that routine. A project is a persistent workspace for grouping conversations, uploading reference files, and setting custom instructions. Lucía creates one project for the application, uploads the guidelines and the report, writes her tone paragraph as the custom instructions, and holds her drafting conversations inside it.

RAG for projects, where RAG stands for retrieval-augmented generation, is how Claude searches the uploaded project files so that its responses are grounded and accurate. In a Claude Enterprise organization, administrators can turn off project sharing or public projects, so whether Lucía can share the project depends on those settings.